**Refusal on Amazon Bedrock, failover to Google Cloud. Can I carry the fallback credit token across and append the partial output?**

No to both. Fallback credit, the beta that lets you retry a refused Claude request on another model without paying to cache the conversation twice, has tighter rules on Amazon Bedrock and Claude Models on Google Cloud (Google managed). A token from either platform redeems only on the platform that issued it. It's bound to your caller identity, as these platforms have no workspaces, and it redeems only with the unchanged request, so adding the partial output to continue the response won't work.

Microsoft Foundry differs: there the token is bound to the organization and workspace, as it is on the Claude API.